**Key, header and address for a first Claude Tag domain call**

Three things go into a first request against a Bundle's allow and block entries. The credential is an Enterprise Admin API key. The headers are the Claude Tag API headers, and since the API is in beta, its beta header value is `experimental-claude-tag-2026-10-21`. The address is built from the Bundle's ID, beginning with `https://api.anthropic.com/v1/organizations/claude_tag/bundles/{bundle_id}`. All of this belongs to the Claude Tag API, which is open only to Claude Enterprise organizations.